**`deleteSession()` and retention in a `SessionStore`**

`deleteSession()` is the only route by which the TypeScript Claude Agent SDK removes data from a `SessionStore`, the external backend for session transcripts, and it does so only when the store implements `delete()`. Apart from that, the SDK never deletes anything there. Retention is your responsibility: implement a TTL, lifecycle policies or scheduled cleanup according to your compliance requirements. Transcripts on local disk under `CLAUDE_CONFIG_DIR` are a separate matter, swept independently by the CLI's `cleanupPeriodDays` setting.